**Q: Claude Code is answering me through Claude Models on Google Cloud (Anthropic managed), so it has to be using the account from my `gcloud auth application-default login`, right?**

A reply doesn't prove that. When the `GOOGLE_APPLICATION_CREDENTIALS` environment variable is set, Claude Code uses the file that the variable names and ignores your Application Default Credentials sign-in, even though answers may still come back. To return to your own sign-in, exit Claude Code, clear the variable in the same terminal, and start Claude Code again:

```bash
unset GOOGLE_APPLICATION_CREDENTIALS
claude
```

The account you signed in with needs `roles/claude.user` on the project.